Kwame works at a small analytics vendor. His team has built a connection that lets agents reach their product, and a colleague has written up the steps for using it well. Now he has to decide how those two pieces should travel to customers together.

Anthropic names two general patterns for combining skills with Model Context Protocol (MCP) servers. An MCP server exposes a system's tools and data to an agent, and a skill teaches the agent how to use them. The first pattern bundles skills and MCP servers together as a plugin, which for Claude can also carry hooks, LSP servers and specialized subagents. The second distributes the skill from the MCP server side: the provider publishes the skill alongside its server so the agent receives both. Kwame's choice is between shipping one plugin package and publishing the skill next to his server.